Placement decides whether a review request reaches Code Review in Claude Code. The request belongs at the very start of a new top-level comment on the pull request, like this:

```
@claude review
```

The same text starts no review from inside an inline comment, a review body, or an edit. When that is where the command went and no **Claude Code Review** check run appeared, repost it as a new top-level comment.